**Two families of tools in Peec AI: a comparison**

Peec AI, a plugin that can be added to Claude from the marketplace on claude.com, is presented there as a way to analyze a brand's visibility across LLMs (large language models). Its eight tools fall into two groups that can be told apart by name alone. Five are listing tools, whose names begin with `list_`. The other three are report tools, whose names begin with `get_` and end with `_report`.

| | Listing tools | Report tools |
|---|---|---|
| How many | Five | Three |
| Name pattern | Starts with `list_` | Starts with `get_`, ends with `_report` |
| Subjects in the names | Projects, brands, prompts, topics, tags | Brand, domain, URL |
| Members | `list_projects`, `list_brands`, `list_prompts`, `list_topics`, `list_tags` | `get_brand_report`, `get_domain_report`, `get_url_report` |

The listing tools name their subjects in the plural, as in `list_topics` and `list_tags`, while the report tools use the singular, as in `get_domain_report`. Only one subject turns up in both groups. Brands have a listing tool, `list_brands`, and a report tool, `get_brand_report`. Projects, prompts, topics and tags appear only among the listing tools, and domains and URLs appear only among the report tools.

On the marketplace page for Peec AI, all eight sit under a single "Tools" heading. The five listing tools come first, starting with `list_projects`, and the three report tools follow, ending with `get_url_report`.